**Design note: a grading pipeline on the Message Batches API**

*Goal.* Score several thousand test answers against one long rubric with Claude Sonnet 5.5 (`claude-sonnet-5-5`). Results are needed the next day, so the pipeline uses the Message Batches API, which handles Messages requests asynchronously at half the standard price.

*Platform.* Batch processing for Messages requests is available on the Claude API, on Claude Platform on AWS, and on Claude Models on Google Cloud (Anthropic managed). The batch design therefore does not force a choice among those three.

*Shared prefix.* Every request starts with the same rubric and ends with a different answer to grade. Prompt caching, which caches a prompt prefix, can be used together with batching, and caching a prefix shared across the batch's requests lowers cost and latency. The rubric goes first in each request so that it forms that common prefix. Cache hits in a batch are best-effort, because requests can run concurrently and in any order, so the cost estimate does not assume a hit on every request.

*Storage.* Since nothing is answered inline, the rubric, the answers and the scores are held server-side until the batch completes and the results are retrieved. The pipeline downloads results once polling shows that processing has ended.

*Cleanup.* With the scores copied into our own database, the job removes the processed batch:

```
DELETE /v1/messages/batches/{batch_id}
```

This call is permitted at any time after processing, so it runs as the last step of the job.